**Q: Experienced C++ dev here, and `SetEvent(new ...)` with no matching cleanup makes me twitch. My reading is that the Zoom Windows Meeting SDK holds on to the listener and cleans it up itself. Have I got that right?**

That matches what the Zoom plugin's SDK architecture guide (in anthropics/knowledge-work-plugins) says: the SDK manages the listener lifecycle, so you create listeners with `new` and let the SDK handle cleanup.

The listeners follow the observer pattern. You register an object once, the SDK keeps it internally, and the SDK invokes its methods when events occur:

```cpp
// SDK maintains the listener internally
audioCtrl->SetEvent(new AudioEventListener());
```

In this snippet `audioCtrl` is the audio controller and `AudioEventListener` is a class implementing `IMeetingAudioCtrlEvent`. You never call the listener's callback methods yourself.